**Can someone show a single Python call that creates a Claude Managed Agents session and gives it a first task?**

Add `initial_events`, the optional list of events delivered at creation, and put one `user.message` in it. With the Python SDK for Claude Managed Agents (beta), assuming `agent` and `environment` already exist:

```python
seeded_session = client.beta.sessions.create(
    agent=agent.id,
    environment_id=environment.id,
    initial_events=[
        {
            "type": "user.message",
            "content": [
                {"type": "text", "text": "List the files in the working directory."}
            ],
        },
    ],
)
```

The message's `content` is a list of blocks, here a single `text` block carrying the instruction. Since the list is non-empty, the agent loop starts in this call and the session is created in the `running` status, so no separate request to send the message is required.